A used-book marketplace imported a warehouse of listings with messy titles and no genre. Nobody is waiting on the cleanup, but the developer's script loops through the listings one request at a time at full price.

Submitting the same work through the Batch API, also called the Message Batches API, cuts that bill in half. Claude Haiku 5.5 requests sent this way get a 50% discount, and it covers both input tokens and output tokens.

Each listing is a short prompt, well within the tier for prompts up to 100,000 tokens, where base prices are $0.10 input and $0.50 output per million tokens. Half of that is $0.05 and $0.25. A cleanup consuming 200 million input tokens and 20 million output tokens costs $30 at base prices and $15 in batch. The model ID on the Claude API remains `claude-haiku-5-5`.